**Role-based access controls in Claude Enterprise**

Role-based access controls (RBAC) let Claude Enterprise admins put users into groups and manage each group's access to Claude surfaces, such as Claude Code or Claude Cowork, and its consumption budget as a unit. This replaces configuring people one at a time and is the most scalable way to govern usage in larger organizations. Groups can be created manually or synced from the organization's identity provider.